**Where to place the handler for unparseable tool JSON in Python**

Most malformed tool input under the Claude API's `eager_input_streaming` flag parses tolerantly, but some is too broken for the SDK to read. That failure appears while the stream is being iterated, which determines where the guard belongs. Code on a tool runner (beta) encloses the runner's loop, because the runners pass the error out through iteration. Code that streams directly in Python encloses the whole `with client.messages.stream(...)` block, and the exception it catches is `ValueError`.